A moving company's quoting software is licensed to local movers, and Claude drafts their estimates. After registering the first mover with Anthropic, a developer stares at the returned string and starts writing a parser, hoping to extract the mover's account number from it later.

There is nothing to extract. The ID of a Claude Platform user profile, the record that sets one end customer's requests apart, starts with `uprof_`, is assigned by Anthropic, and is opaque: it holds none of the details supplied at creation.

The developer drops the parser and stores the ID in a column of the mover's row in the app's own database. `POST /v1/user_profiles` is called once per end customer, so the mover gets one profile rather than one per estimate. Each later Claude API request for that mover carries the stored ID, which attributes the request to them.